A developer might feed search results to an agent through a tool result, turn citations on for each block, and then find no citation references in the agent's messages. On Claude's Managed Agents that outcome is expected. Setting `citations.enabled` to `true` on `search_result` blocks doesn't add citations to the `agent.message` event. The Messages API behaves differently: with the same setting, Claude attaches citations to the text blocks that draw on the search result.